**Can each team in our Claude organization keep its own IP allowlist, maybe updated by a script?**

A script is possible, but the list isn't per team. IP allowlisting (beta) uses a list of IP ranges that applies to the whole organization, so every team's networks go on it together. An organization admin or owner creates it in settings. In a Claude Enterprise organization, that job belongs to owners and primary owners. On every covered request, Anthropic looks at the public IP address the request came from, compares it with the list, and denies the request if the address isn't allowed. To update the ranges from your own systems, use the Admin API.